To price a Messages API response in which an executor model consulted an advisor such as `claude-opus-5-6`, split the tokens by who produced them. The beta advisor tool of the Claude API runs each consultation as a separate sub-inference, billed at the advisor's rates rather than the executor's. The response lists every step with a `type`: `"message"` marks executor work and `"advisor_message"` marks advisor work, with a `model` field naming the advisor on the latter. That list is the `usage.iterations[]` array.